**Two moments at which a file can enter a Claude Managed Agents session (Java)**

An agent in Claude Managed Agents (beta) does its work in a *session*. A file on the developer's disk reaches that session by way of an upload: the file is sent to the platform, the platform returns an ID, and a *file resource* carrying that ID is attached to the session. In the Anthropic Java SDK the upload reads from a `java.nio.file.Path`:

```java
var dataCsv = Path.of("data.csv");
var file = client.beta().files().upload(FileUploadParams.builder().file(dataCsv).build());
```

What happens next depends on whether the session exists yet. In both cases the building block is a `BetaManagedAgentsFileResourceParams` with `.fileId(file.id())`.

*At creation.* The resource joins the other settings on the `SessionCreateParams` builder, next to the agent, the environment and async tools. The agent and environment were created beforehand. Here `mountPath` makes the upload available at `/data.csv`:

```java
var session = client.beta().sessions().create(SessionCreateParams.builder()
    .agent(agent.id())
    .environmentId(environment.id())
    .asyncTools(BetaManagedAgentsSessionAsyncToolsEnabledParams.builder().build())
    .addResource(BetaManagedAgentsFileResourceParams.builder()
        .fileId(file.id())
        .mountPath("/data.csv")
        .build())
    .build());
```

*While the session is open.* A separate call attaches the file. It takes the session ID first, and the file resource travels inside a `ResourceAddParams` wrapper:

```java
var resource = client.beta().sessions().resources().add(session.id(), ResourceAddParams.builder()
    .betaManagedAgentsFileResourceParams(BetaManagedAgentsFileResourceParams.builder()
        .fileId(file.id())
        .build())
    .build());
```

The two routes differ in shape. `.addResource(...)` accepts the file resource directly, whereas `resources().add(...)` needs the extra builder around it. The second route also returns an object for the attachment, and its `resource.id()` has the form `"sesrsc_01ABC..."`, an identifier separate from `file.id()`.